An individual memory in the Claude Memory Stores beta API has the address `/v1/memory_stores/{memory_store_id}/memories/{memory_id}`, which carries both the store's ID and the memory's ID. Three methods act on it:

```
GET    /v1/memory_stores/{memory_store_id}/memories/{memory_id}
POST   /v1/memory_stores/{memory_store_id}/memories/{memory_id}
DELETE /v1/memory_stores/{memory_store_id}/memories/{memory_id}
```

GET retrieves the memory, POST updates it, and DELETE deletes it.